**I have a big pile of emails to turn into JSON records with Claude. Can I batch that, and can I count tokens beforehand? Also curious whether streaming is an option for the live version of the app.**

Yes to all three. Structured outputs, which make Claude's responses follow a JSON schema that you supply, are compatible with these Claude API features:

* **Batch processing** handles structured outputs at scale, at a 50 percent discount, which suits your backlog of emails.
* **Token counting** gives you the count without compiling the schema.
* **Streaming** delivers the structured output in pieces, for the live app.

For the streaming case, check the stop reason in the `message_delta` event before using the result, and set idle timeouts above 30 seconds.